**`clear_at_least`, `exclude_tools` and `clear_tool_inputs`**

These three optional fields refine a `clear_tool_uses_20250919` edit in the beta Messages API's `context_management`. `clear_at_least` (`type: "input_tokens"` with a `value`) sets a minimum: context is modified only if at least that many tokens can be removed. `exclude_tools` lists tool names whose uses are preserved from clearing. `clear_tool_inputs` is a boolean for clearing all tool inputs, or a list of specific tool inputs to clear. The tool name below is an example.

```json
{
  "type": "clear_tool_uses_20250919",
  "clear_at_least": {"type": "input_tokens", "value": 3000},
  "exclude_tools": ["save_note"],
  "clear_tool_inputs": true
}
```